Three copies of Priya's Python inventory server run behind a gateway. Her operations colleague pins each client to one copy by reading an identifier from a request header, and both of them would like to drop that routing rule.

That header is `Mcp-Session-Id`, the session identifier of the Model Context Protocol (MCP). The MCP Python SDK offers a stateless mode in which the server generates no session ID. SEP-2567 (created 2026-03-11, status Final) cites the Python setting:

```python
stateless_http=True
```

According to SEP-2567, a gateway needs sticky routing only because its upstream servers are stateful. If Priya's server keeps nothing per session, the rule can go. If it does keep state, she migrates to explicit handles, which are server-minted IDs passed in tool arguments, so that any replica can serve the state from shared storage.